How other financial services teams are putting Claude Code and the Agent SDK into production is one subject of a webinar that claude.com offers on demand. Viewers learn practical approaches that such engineering teams are using to accelerate development, which the page says they can apply to their own deployments. The webinar is "Claude Code for Financial Services," with Boris Cherny.